**Q: Build or use pre-built: what rule did Box end up with?**

The principle that emerged from Box's work with Anthropic's Skills API was to use pre-built skills where the expertise is general and already trained in, and to build your own where the knowledge is yours. Box followed it by using Anthropic's skills for document creation in the Box Agent, its AI agent. In Anthropic's Box case study, Darryl Sladden, Staff Product Manager for AI at Box, tied the choice to where AI is heading: "The trajectory of AI is really what we're betting on for this." He continued, "Our advice is to look at each capability not only how it is now, but how it will be in six months."